The term async call has a precise meaning in async tools on the Claude Messages API, a feature of select models such as Claude Opus 4.8. It is a tool call whose first result, the one in the `user` message right after the call, is a `tool_result` block with `status: "running"`. Such a call counts as running up to the point when its final result, meaning any `tool_result` block that is not a running one, is in `messages`.